# Timeline: docket-watcher from Setup to Docketed Date

This timeline follows `docket-watcher`, the court-docket monitoring Managed Agent template in Anthropic's anthropics/claude-for-legal repository, through its stages of use.

**At setup.** The team exports four variables: `ANTHROPIC_API_KEY`, `TRELLIS_MCP_URL`, `COURTLISTENER_MCP_URL` and `GDRIVE_MCP_URL`. The Trellis and CourtListener values must be the deployment's own endpoints, authenticated in whatever way the platform requires. The `GDRIVE_MCP_URL` value, or a substitute, identifies where the jurisdiction-rule tables are kept.

**At deployment.** With the variables set, one command deploys the agent:

```bash
../../scripts/deploy-managed-agent.sh docket-watcher
```

**Each week.** The README recommends a weekly schedule for most matters.

**Each day.** Some matters call for a daily schedule: those with a hearing inside 14 days, those in a `trial` or late-`discovery` posture, and those with `risk: critical`.

**During every run.** Filings come in as untrusted input. They are public records, but whoever filed them controls the text and can plant prompts, URLs and instructions aimed at the agent. The work is therefore isolated in three tiers: `docket-reader`, then `deadline-mapper` / Orchestrator, then `tracker-writer`.

**After every run.** The computed deadlines are leads and are not yet calendar entries. Before a date is docketed, a licensed attorney verifies it against the controlling local rule, standing order and case management order, because missing a court deadline has malpractice consequences. The README divides the roles this way: "This agent surfaces deadlines; a human verifies and dockets them."